**`speed: "fast"` and its fallback, `"standard"`**

`speed: "fast"`, set in the `model` field of a Claude Managed Agents (beta) agent, runs the model in fast mode at premium prices. The value doesn't persist through an update to a new model unless you send it again: when the update leaves `speed` out, it is `"standard"`. On a model that supports fast mode, add `"speed": "fast"` to the `model` object alongside the new model's ID to keep it.